A nonprofit's part-time developer has an action in the email agent demo (`anthropics/claude-agent-sdk-demos`) that saves expenses correctly. Staff still can't see the new totals afterwards, and when something throws, nobody learns why.

The example `add_expense` action in the email agent's UI State and Components Specification handles both endings. On success it returns `success: true`, a message and a `components` array with one instance that binds the `spending_chart` component to the updated UI state. Its catch block logs with `context.log` and returns `success: false` with an error message. Inside the TypeScript handler, where `stateId` is `'financial_dashboard'`:

```typescript
try {
  // update and save state
  return {
    success: true,
    message: `Added $${params.amount} expense in ${params.category}`,
    components: [{
      instanceId: `comp_${Date.now()}`,
      componentId: 'spending_chart',
      stateId
    }]
  };
} catch (error) {
  context.log('Error adding expense', { error: String(error) });
  return {
    success: false,
    message: `Failed to add expense: ${(error as Error).message}`
  };
}
```

The developer adopts both return paths.